Elena, a systems analyst, is trying to establish when her company stopped letting staff carry logins from other browsers into the Claude desktop app. She has searched the audit log export twice and found no event for it.

She is looking in the wrong place. The setting is **Import cookies from other browsers**, which allows or blocks cookie import for Claude's built-in browser on Team and Enterprise plans. Changes to it don't appear as their own event in the audit log export. If the organization has the Compliance API turned on, changes to this setting are recorded there under this name:

```
built_in_browser_data_import_enabled
```

Elena first confirms that the Compliance API is turned on for her organization, then looks for `built_in_browser_data_import_enabled` in its records.